**`io.modelcontextprotocol/skills`**

`io.modelcontextprotocol/skills` is the identifier of the Skills extension, an official extension to the Model Context Protocol (MCP). Its specification is published in the modelcontextprotocol/ext-skills repository on GitHub, and the Skills Over MCP Working Group maintains it. SEP-2640, which covers the extension, has Final status. SDK and host support is still being implemented, so current coverage should be checked in the client support matrix and in the implementations list kept in the ext-skills repository.